**`history.md` in a matter workspace**

`history.md` is each matter's append-only event log, most recent entry at the top, as defined by the matter-workspace skill in Anthropic's claude-for-legal product-legal plugin. A matter is one client engagement, and its slug is its folder name. The seed template holds one dated "Matter opened" entry recording the completed intake, the slug, active status and any initial context worth preserving beyond `matter.md`:

```markdown
## [YYYY-MM-DD] — Matter opened

Intake completed. Slug: `[slug]`. Status: active.
[Any initial context worth preserving beyond matter.md — e.g., "Opened in response to inbound MSA draft from [counterparty]."]
```